**Q: I manage Windows fleets and want to know what the Anthropic Sandbox Runtime (srt) `windows-install` step creates. Where does the account's password end up?**

The step provisions three things: the `srt-sandbox` local user account, the `sandbox-runtime-users` local group, and a machine-wide Windows Filtering Platform (WFP) filter set keyed on the `srt-sandbox` SID (security identifier).

The account gets a random password, stored DPAPI-encrypted in the registry at `HKLM\SOFTWARE\sandbox-runtime`. That storage is machine-wide, which has two consequences. Fleet installs that run as SYSTEM work, and when one user rotates the password, the rotation updates the same copy the other users read. Re-running the install is what rotates it. Windows support in srt is alpha.